Getting a ready-made skill into Claude Code, for the skills that are pre-built in official plugins, means installing the plugin with `/plugin install`. Running a skill by hand takes `/skill-name`, with the skill's own name after the slash, and Claude may also invoke a skill automatically when it is relevant. Both invocation routes and the install command are described in the skills reference of claude-automation-recommender, part of the claude-code-setup plugin.